Joining Claude Academy course records to a staff directory takes a user ID or an email address. The Admin API, for Claude Enterprise organizations that don't have HIPAA readiness enabled, supplies both in a nested object on each enrollment:

```json
"actor": {
  "type": "user_actor",
  "user_id": "user_01J3K4L5M6N7P8",
  "email_address": "sam@example.com"
}
```

Other types may be introduced by Anthropic, so don't assume this shape. In Python, read `user_id` and `email_address` only under the condition `if enrollment.actor.type == "user_actor":`.